**Q: Why are there asterisks all over the texts my app sends with Claude's replies?**

Those asterisks are Markdown, a syntax that marks bold text with asterisks and list items with hyphens. A phone shows them as plain characters. Check whether your prompt says the reply will be sent as a text message. In a Claude Academy example for Claude Platform, a dental reminder prompt never mentioned texting, and the recorded reply included lines like these:

```
**Date:** Thursday, March 12
**Time:** 2:30 PM

**Before your visit:**
- Please arrive about 10 minutes early.
```

To fix it, state as context that the reply goes out as a text, and say in the output format instructions whether Markdown can be used. Then read new replies as raw text to confirm the symbols are gone.